Platform support for Anthropic's Messages API covers seven platforms, and its status is stable on every one of them:

- Claude API
- Amazon Bedrock
- Amazon Bedrock (bedrock-runtime)
- Claude Platform on AWS
- Claude Models on Google Cloud (Anthropic managed)
- Claude Models on Google Cloud (Google managed)
- Microsoft Foundry

The Messages API is the interface that gives direct prompting access to Claude models.